# Reading a refusal: two Linked billing error codes side by side

When the Claude API refuses a request that an app bills to a customer through Linked billing (part of Claude Platform OAuth, in beta), the error code separates a lost connection from a money problem. A connection is the link between the app and the customer's Claude organization.

| | `user_profile_billing_not_authorized` | `linked_organization_spend_limit_reached` |
| --- | --- | --- |
| Meaning | The customer's connection has ended | A spending control or missing credit blocks the request |
| Detail | Typically starts within about 10 seconds of the ending, if the app still exists and no new connection took its place | Three possible causes, and the error names none of them |
| Variant | `401 authentication_error`, possible when the request uses the ended connection's access token | None listed |

**The connection error can be the first sign of an unlink.** Anthropic sends the developer neither a webhook event nor an email when a customer unlinks the app. A team that doesn't want to find out through failed requests has to pick an interval for checking whether each customer is still linked.

**The spending error needs the customer's help.** Its cause is one of these:

- the cap that the customer set for this app
- the **Monthly spend limit** of the customer's organization
- a lack of credit that can pay

The app can't view the cap or its consumption, so it shouldn't guess. A suitable message reads: "Claude refused this request. Please check your spend cap for our app, your organization's Monthly spend limit, and your credit."